When no requests are arriving, Modal scales the sandbox running the Python Claude Agent SDK agent down to zero. The Claude Cookbook recipe "Hosting your agent" still ends its Modal tier with a cleanup step, to avoid being billed for idle resources. That step does two things: it terminates the sandbox and it deletes the volume named `research-agent-sessions`. Both are handled by one script, `teardown.py`:

```bash
python hosting/modal/teardown.py
```